**When nobody can sign in to a Claude for Government tenant**

If sign-in is disabled for every person in a Claude for Government tenant, two conditions on Anthropic's side can cause it: Anthropic is still completing the tenant's initial setup, or Anthropic has deactivated the tenant. In both cases the power to change it rests with Anthropic alone. There is a simple way to rule out the first condition. Once a tenant administrator can get in, Anthropic's initial setup of the tenant is complete.